**Q: I've got a 650,000-word archive that, by my old math, fit into a 1M-token Claude context. Would it fit on Claude Mythos 5.2?**

Probably not. Your math reflects models released before Claude Opus 4.7, which fit about 750k words into 1M tokens. Claude Opus 4.7 introduced the current tokenizer, on which 1M tokens works out to roughly 555k words, or about 2.5M Unicode characters.

Claude Mythos 5.2 has a 1M-token context window, so 555k words is the estimate to plan with, and a 650,000-word archive overshoots it by around 95,000 words. Both word counts are approximations. Use the lower one for the current tokenizer and the higher one only for models older than Claude Opus 4.7.